**Letting a non-Owner set up particular Claude Tag channels**

Setup of specific channels in Claude Tag can be handed to an organization member who lacks the Owner role. In every assigned channel, this person picks the default model and looks after the credentials and plugins in that channel's own bundle, the named set of access Claude uses for the work. They can add repositories too, provided their own GitHub account is an admin of them. A member named to this job is a channel manager.